A developer at a recipe-kit company is sketching a monthly script for the connector between Claude and the order system. It would fetch a token, request a new certificate and restart the proxy.

Her MCP tunnel in Claude Enterprise uses a setup token, so the script is unnecessary. Installs with a setup token or their own certificate authority (CA) have a daily renewal. Once 30 days or less remain on the server certificate, it signs a new one with the install's CA. No token or API call is involved, and that install's proxy does not need a restart.

Her remaining task is to verify that renewal works on each install of the tunnel stack. Installs that supply their own server certificate, including every `kubectl apply` install, renew it themselves.